**Sandbox networking checklist for self-hosted Claude Managed Agents 0.20.0?**

Two checks belong on it. If code in your sandboxes uses the egress gateway, look at how it spells hostnames. Write them in lowercase, for example `files.example.com` and not `Files.Example.com`, or the requests can be refused.

If you deploy on Kubernetes, confirm that pings from sandboxes are blocked. Having network policies in place doesn't settle the question, because some network plugins let pings bypass those policies. On such a cluster, a sandbox might be able to send data out inside pings.